The `incident-investigate` checklists in Anthropic's claude-tag-oncall plugin close their severity questions with "Is there a workaround, and is margin left?" Urgency goes down, they say, when users can retry or take another path, or when a temporary mitigation is holding. It goes up when a system is running on its last replica, zone or provider, even while nothing is failing yet.